Can a system prompt get Claude Sonnet 5.5 to ask its advisor model for help more often? In Anthropic's 20-problem SWE-bench Pro check on September 24, 2026, with Claude Opus 5.5 advising, the change amounted to one problem: 4 of 20 instead of 3 at `xhigh` effort. At the default `high` effort, the count stayed at zero in both configurations. The prompt under test was the one that the advisor tool documentation suggests for coding tasks.